A consulting firm's managing partner has two groups asking for help. Analysts want to hand off research and first drafts of client decks while keeping the final say. Two in-house engineers want assistance with an old codebase nobody enjoys touching.

Anthropic's Claude on AWS page lists a product for each under Claude Enterprise in AWS Marketplace, the Claude Apps option billed through AWS Marketplace. Claude Cowork is for delegating tasks: Claude does research, builds polished, on-brand deliverables, and shows its work, while the user reviews, edits, and decides what ships. Claude Code helps engineers move faster on work they already do, in any IDE (a code-editing environment) or terminal, and supports refactors, debugging, test coverage, and legacy code. The analysts would use Cowork, and the engineers would use Claude Code.